Freeing a terminal doesn't have to kill work already under way in Claude Code. Running background shell commands, `/loop` scheduled tasks and backgrounded subagents continue after the conversation leaves the foreground, and MCP tasks on remote servers can also survive the move. One condition applies to subagents: each moves together with whatever it launched, and if any piece of that can't move, the subagent doesn't carry over. This is what happens when a session is backgrounded, for example with `/background` or `/bg`, so that it runs unattended and is listed in agent view, a research-preview screen.